LibreOffice (`soffice`) and `pdftoppm` are both dependencies of the pptx skill in Anthropic's anthropics/skills repository. LibreOffice is auto-configured for sandboxed environments through the skill's script `scripts/office/soffice.py`. `pdftoppm` comes from Poppler. Claude uses the pair when it converts a presentation to a PDF and then to slide images for visual inspection.